The **Export** button on the **Settings > Import & export** page of Claude Desktop (Claude for Government) starts the export of your data to a zip file for another computer. It appears when your organization allows the move. If the page doesn't show it, take two steps in order: update Claude Desktop first, and then ask your administrator.